**Pausing just as Claude hands off an instruction**

Mei, a product manager, learns that a launch is frozen and halts her project at once. At that moment Claude was passing her latest scope change along to the part of the project drafting the release notes, and she wonders whether it is lost.

Her organization deploys Claude Desktop with its own model provider and has turned on the project coordinator. Her Cowork project therefore has a project chat, where Claude can write to threads, and it can be paused from the project's settings under **Advanced** with **Pause project**.

If Claude in the project's chat was writing to a thread just as the project was paused, the failed delivery isn't forgotten. After Mei chooses **Resume**, Claude learns that its message didn't arrive and can send it again.